A hospital archivist is short of shelf space and asks when the boxes from a finished study can be shredded. The clinical-trial-protocol skill, from Anthropic's anthropics/life-sciences GitHub repository, states retention periods in its guidance for protocol Section 10.9.

According to the skill, ICH-GCP (the good clinical practice guideline) requires a minimum of 2 years after the last approval of a marketing application, or longer per local regulations. For devices, it cites 21 CFR 812.140: 2 years after the investigation is terminated or concluded. For drugs, it cites 21 CFR 312.62: 2 years after the marketing application is approved or 2 years after the IND (investigational new drug application) is closed.

The archivist's actual date comes from the sponsor, who specifies the exact retention period, typically 15-25 years. The skill adds that sites are notified when records may be destroyed, so she waits for that notice.